`starting_at` is the required query parameter of `GET /v1/organizations/analytics/user_cost_report`, the legacy per-user cost report for Claude Enterprise organizations. It sets the inclusive start of the date range and takes a timezone-aware RFC 3339 timestamp. The value may not be earlier than 2026-01-01T00:00:00Z. On the first page of results, it must also fall on a UTC day no more than 456 days before the current UTC day.

```http
GET /v1/organizations/analytics/user_cost_report?starting_at=2026-04-01T00:00:00Z
```